A `web_fetch_tool_result` block in a Claude API response reports what the `web_fetch` server tool retrieved. For a text page it nests three levels: a `web_fetch_result` with the `url`, a `document` inside that, and a `source` of type `text` whose `data` field holds the page text. The `tool_use_id` field carries the `srvtoolu_` id of the call.

```json
{
  "type": "web_fetch_tool_result",
  "tool_use_id": "srvtoolu_01HxbWnMRmbWyMfUtJKC45rA",
  "content": {
    "type": "web_fetch_result",
    "url": "https://example.com/article",
    "content": {
      "type": "document",
      "source": {
        "type": "text",
        "media_type": "text/plain",
        "data": "Full text content of the article..."
      }
    }
  }
}
```